**How does the Claude SDK pick which failures get another attempt? My logs show a 500 that was never repeated.**

Look at that response's headers first. When a failed Claude API response includes `x-should-retry`, the SDK obeys it: `true` means retry and `false` means don't, so a 500 marked `false` gets no second attempt.

Only when the header is missing does the SDK fall back to its default list, which covers connection errors, timeouts, and the statuses 408, 409, 429, and anything from 500 up. If your code is in Go, there is one more explanation to check: the Go SDK retries some create methods in fewer cases than this rule describes.